**Users of my research assistant think it crashed during long questions. I don't want to dump Claude's reasoning on them, just a hint that work is happening. Is there something lightweight?**

Thinking titles fit this case. They are a beta feature of the Claude Messages API, for Claude 4 and later models. A thinking title is a short status line that says what Claude is working on, such as "Outlining the bulk copy and change capture step." Titles stream while Claude is still thinking, so your interface has something to display during the stretch when no answer text has arrived. To receive them, stream the request, set `thinking.display` to `"titles"`, and send the `thinking-display-titles-2026-12-01` beta header. Keep your own indicator as well, because a thinking block can have no titles.